**Old access token rejected before its expiry time?**

*A worker still had the token from before our last Linked billing refresh. It hadn't reached its hour yet, so I figured it stays valid. We got `401 authentication_error`.*

That response is expected. Refreshing a customer's OAuth tokens retires the earlier access token: it stops working within a few minutes, and after that a request sent with it gets `401 authentication_error`. One hour is only the maximum lifetime. Move every caller to the new access token right after each refresh, which for an agent sandbox means rewriting `credentials/customer.json`. The same error is a useful check that replaced tokens have stopped working. This behavior belongs to Linked billing in the Claude Platform OAuth beta.